**I'm new to the litigation-legal plugin in claude-for-legal. If I triage a demand letter and decide it deserves its own matter, do I have to retype everything into intake?**

No. When you choose to create a matter, the `demand-received` skill, which triages inbound demand letters, tells Claude to hand off to `/matter-intake` with fields already populated. The handoff carries the counterparty, the type, an initial theory framed defensively, and a source marker showing that the matter came from an inbound demand letter:

```yaml
source: demand-letter
```

This handoff happens in Step 7 of the skill and depends on the triage recommendation together with your confirmation. A "matter" here means an entry in the portfolio that the plugin tracks in its log.